`client.Beta.Vaults` is the entry point in the Anthropic Go SDK for managing vaults, the stores in which Claude Managed Agents keeps MCP server credentials. `Vaults.New` creates a vault and `Vaults.Archive` archives it. Credentials sit one level deeper: `Vaults.Credentials.New` adds one to a vault, and `Vaults.Credentials.Update` rotates it. Archiving takes the vault ID and an empty `anthropic.BetaVaultArchiveParams{}`.

```go
vault, err := client.Beta.Vaults.New(ctx, anthropic.BetaVaultNewParams{
    DisplayName: "Alice",
})
if err != nil {
    panic(err)
}

_, err = client.Beta.Vaults.Archive(ctx, vault.ID, anthropic.BetaVaultArchiveParams{})
```